So that a single malformed tool definition does not block a server's valid tools, an MCP client on Streamable HTTP drops only the offending tool: it must leave that tool out of the `tools/list` result. The trigger is any `x-mcp-header` value, the schema annotation for mirroring a parameter into a header, that violates its constraints, such as a case-insensitive duplicate. Clients on other transports like stdio may ignore these annotations altogether. SEP-2243, a Model Context Protocol proposal created 2026-02-04 with Final status, set this rule and does not reflect later protocol changes.